A team that keeps its deals in HubSpot, Salesforce, Pipedrive, Zoho CRM, ActiveCampaign or GoHighLevel, and advertises on Google Ads, Meta Ads, Microsoft Ads, LinkedIn Ads or TikTok Ads, can connect those services from Claude along with Google Analytics 4 (GA4). All of them are named as supported by Windsor.ai for CRM & Pipeline, a plugin listed in the Claude marketplace.